When an agent on a self-hosted Claude Managed Agents server fetches a long web page, the operator may want to bound how much of that page reaches the model. The bound is counted in tokens and applies to each page that `web_fetch` retrieves. The setting has no preset value, so the operator supplies the number in `web_tools.max_content_tokens`, which corresponds to the environment variable `CMA_WEB_TOOLS__MAX_CONTENT_TOKENS`.